**Any gotchas mixing strict tools with Claude's unbuffered tool streaming? I assume they simply stack.**

They don't stack neatly, and there are two things to plan for. First, fine-grained tool streaming in the Claude API (`eager_input_streaming: true` on the tool) doesn't promise a steady trickle for a strict tool. Its input might come in larger parts, or entirely at the end of the call.

Second, the block for a strict tool call can remain open with its input cut short. Two rules follow. Run the tool only if the response's stop reason is `tool_use`. And when you build the next request, leave out any block that is still open; it must not be sent back.